`agents/openshell-demo.md` defines the agent for the NVIDIA OpenShell demo in anthropics/claude-quickstarts. It turns off `web_fetch` and `web_search` and pins the toolset that `ant beta:worker run` serves:

```
tools: [{type: agent_toolset_20260401}]
```

The demo's `Dockerfile` builds the sandbox image from `debian:12-slim`. It adds `ant`, pinned at 2.0.0 through `ARG ANT_VERSION` and checked against a pinned SHA-256, along with `rg`, `git`, `curl`, `jq`, a non-root user and `/workspace`. It declares no entrypoint, since OpenShell ignores one.